**Breezy HR MCP: webhook tools**

Breezy HR MCP is a Claude marketplace plugin that connects Claude to a user's Breezy Hire instance, and its listed tools include two for webhooks:

- `create_webhook_endpoint`
- `delete_webhook_endpoint`

The pair appears in the same list as the plugin's tools for adding records and for retrieving candidate, company, pipeline and position data.